**Briefing: Five Claude Platform Tools Reach General Availability**

*What happened.* On February 17, 2026, Anthropic graduated five tools to general availability on the Claude Platform: code execution, memory, programmatic tool calling, tool search and tool use examples. The stated purpose was to help agents perform better on token-intensive tasks.

*What each tool does.*

- **Code execution** gives an agent a sandbox in which it can run code during a conversation, whether to filter context, analyze data or perform calculations.
- **Memory** stores and retrieves information across conversations by means of a persistent file directory. An agent can hold on to context without keeping all of it in the context window.
- **Programmatic tool calling** runs complex workflows that span several tools in code, and the intermediate results stay out of the context window.
- **Tool search** lets an agent discover tools dynamically from large libraries, so that it need not load every definition into the context window.
- **Tool use examples** are sample tool calls written directly into tool definitions. They show usage patterns and cut down on parameter errors.

*How this relates to web search.* Anthropic said it had earlier found that using code to filter results worked well across other agentic workflows, and that it had added code execution and programmatic tool calling to its API to give the approach native support. On the same date, it carried those techniques over to its web search and web fetch tools under the name dynamic filtering, in which Claude writes and runs code to filter results before they reach the context window.